Narrative Analysis is a framework in the competitive-brief skill, part of the marketing plugin in Anthropic's knowledge-work-plugins repository, that identifies each competitor's story arc. Villain is the problem or enemy they position against, such as the status quo, legacy tools or complexity. Hero is whoever stars in their story: the customer, the product or the team. Transformation is the before/after they promise, and Stakes is what happens if you do not act. According to the skill, this reveals positioning strategy and emotional appeals.